**Seeing what the MCP Registry sees**

To find out how a domain answers the official Model Context Protocol (MCP) Registry, currently in preview, imitate the Registry's verification request, preferably from outside your own network. That means asking for `/.well-known/mcp-registry-auth` with `Accept: text/plain` and the user agent `mcp-registry/1.0`, then inspecting both the body and the HTTP status. The body should be the proof record (`v=MCPv1; k=...; p=...`) that `mcp-publisher login http` prints. A single `curl` call does it:

```bash
curl -sS -o - -w '\n%{http_code}\n' \
  -H 'Accept: text/plain' \
  -A 'mcp-registry/1.0' \
  https://example.com/.well-known/mcp-registry-auth
```